Omar is adding a shared pointer to a remote tutoring app built on the Zoom Video SDK for Windows. He has the pointer's coordinates in a JSON object, but his helper for messaging every participant accepts only wide strings.

The partner-built Zoom plugin in Anthropic's knowledge-work-plugins repository covers this in its example for the command channel, which carries custom data between participants. Its `SendJsonCommand` function does the whole job:

```cpp
void SendJsonCommand(CommandHandler* handler, const std::string& type, 
                     const Json::Value& data) {
    Json::Value root;
    root["type"] = type;
    root["data"] = data;
    
    Json::StreamWriterBuilder builder;
    std::string jsonStr = Json::writeString(builder, root);
    std::wstring wideStr(jsonStr.begin(), jsonStr.end());
    
    handler->SendToAll(wideStr);
}
```

The function fills in `root["type"]` and `root["data"]`, then serializes the object with `Json::StreamWriterBuilder` and `Json::writeString`. That produces a `std::string`, so it is copied into a `std::wstring`, the type that `SendToAll` takes. `CommandHandler` is the example's wrapper class around the channel, and `SendToAll` broadcasts to all participants. Omar calls it this way:

```cpp
Json::Value posData;
posData["x"] = 100;
posData["y"] = 200;
SendJsonCommand(cmdHandler, "position", posData);
```